The Gusto plugin, which connects Claude to the payroll and people data in a Gusto account, includes seven tools named for employees and compensation:

- `list_employees`
- `get_employee`
- `get_employee_earnings_summary`
- `list_employee_home_addresses`
- `get_employee_home_address`
- `get_employee_rehire`
- `get_compensation`

Two of the names begin with `list_` and five begin with `get_`. All seven appear in the tool list on the plugin's Claude marketplace page.